**My remote MCP server sits behind OAuth and I already have an access token. Where does it go in a Claude API request?**

With the MCP connector, the beta Messages API feature that connects Claude to remote Model Context Protocol (MCP) servers, the token belongs in that server's own entry in the `mcp_servers` array. Set it as the `authorization_token` field, next to `type`, `url` and `name`:

```json
{
  "mcp_servers": [
    {
      "type": "url",
      "url": "https://example-server.modelcontextprotocol.io/sse",
      "name": "authenticated-server",
      "authorization_token": "YOUR_ACCESS_TOKEN_HERE"
    }
  ]
}
```

You complete the OAuth flow yourself before calling the API, and you refresh the token as needed. The Authorization part of the MCP specification explains the OAuth flow in detail.